Some latency work on the Claude API does more for the perceived wait than for the real one. A developer aiming at what users see during the wait has three levers to try: streaming the requests that users watch, filling the thinking phase so it is not blank, and acting on long tool inputs while they stream. Because these changes look cosmetic, skipping the eval may seem safe, but each one has to go through it like every other latency change.